**Bash on Windows: shortcuts and system files**

Bash commands in Claude Code on Windows gained an extra prompt in version 2.1.341, released December 9, 2026. They were changed to ask first in three cases: writing, moving or deleting. The files covered are shortcuts, which have the `.lnk` extension, and system files. The change was listed for Windows specifically.